Marisol, a freelance developer, has been asked to add calling to a client's sales tool. She has found Zoom's public example app and wants to know whether anyone has checked it before she copies from it.

A review exists. The Zoom plugin, a partner-built Claude plugin in the anthropics/knowledge-work-plugins GitHub repository, includes a reference file in its phone skill that examines Zoom's CRM sample app at https://github.com/zoom/CRM-Sample. The file is:

```
partner-built/zoom-plugin/skills/phone/references/crm-sample-validation.md
```

It records the architecture patterns worth adopting, the environment keys the sample uses and the app's lifecycle. It also lists contradictions and drift issues, meaning places where the sample is inconsistent with itself or with Zoom's migration docs. Marisol can read the patterns to plan her build and the drift list to see what she should not copy unchanged.